**Q: One of my in-process MCP tools can run for a long time. If I disable its server partway through a call, Claude just waits for my handler to finish first, right? I'm on the TypeScript Agent SDK.**

No, Claude doesn't wait. When you use the `Query` object's `toggleMcpServer()` method to disable an in-process server, meaning one created with `createSdkMcpServer()`, its tool calls that are still running are failed. Claude receives an error result for each of those calls immediately, without waiting for your handler to return.

Disabling also disconnects the server and removes its tools from the session, which requires Claude Code v2.1.286 or later for in-process servers. It makes no difference whether you passed the server in `mcpServers` or added it with `setMcpServers()`.